A cloud specialist adds a new AWS option to the provider block of Anthropic's Terraform provider. The option is accepted only when certain related options are also set, and she asks how the compatibility check will learn a valid combination.

`tfcompat`, the breaking-change tool in anthropics/terraform-provider-anthropic, generates most of its test configurations by searching the older build's schema. Provider settings that are valid only together, such as the AWS and Google Cloud ones, come from a file instead: `seeds.json`, located at `tools/tfcompat/seeds.json`. A seed should be added with each new setting of that kind, so she adds an entry along with her option.

The file is passed with the `-seeds` flag:

```sh
go run -C tools/tfcompat ./cmd/tfcompat -seeds "$PWD/tools/tfcompat/seeds.json" "$PWD/../old" "$PWD"
```